**Q: When does `await startup()` come back in the TypeScript Agent SDK, and how can I find out why it failed?**

The promise resolves to a `WarmQuery`, the handle that accepts your prompt later, after two things have happened: the Claude Code subprocess has spawned, and it has completed its initialize handshake.

On a rejection, check the error for a `startupFailureReason` property, which holds a `startup_failure_reason` value. The property is untyped, so TypeScript code needs a cast to read it, and it requires Agent SDK v0.3.312 or later.

```typescript
import { startup } from "@anthropic-ai/claude-agent-sdk";

try {
  const warm = await startup({ options: { maxTurns: 3 } });
} catch (error) {
  const reason = (error as { startupFailureReason?: unknown }).startupFailureReason;
  console.error("Startup failed:", reason ?? error);
}
```